A pharmacy-delivery startup has two wishes for its Claude API setup. The internal team that drafts driver instructions should never run up a surprise bill, and the customer-facing chat should get more capacity than the company has today.

Workspaces on Claude Platform solve the first wish and not the second. A workspace is a division of an organization's API usage, for example one per team or project. Each can carry two kinds of custom cap: a spend limit on monthly spending, and rate limits on requests or tokens per minute. They exist to guard against overuse and to share resources fairly.

Both caps work in one direction only. They hold a workspace under the organization's limits and cannot lift those limits. The driver-instructions workspace can be capped tightly, while the chat workspace can at most use what the organization already has.